### Evidence for auditing before the model comparison

*Experienced with evals, skeptical by default. What supports doing a mechanical prompt audit before comparing Claude models and effort levels?*

There is one relevant observation, and it is indirect. In an earlier cost-reduction program, cells (model plus effort combinations) that ran an audited prompt scored far above swap-only cells, where just the model had changed, on the same eval. That pattern suggests the upfront audit recovers much of the quality gap. It does not tell you how the down-left re-probe will turn out, meaning the retest of one cheaper cell after prompt tuning. For that retest the evidence is suggestive, not measured: the recorded rescue of a cheap cell came from later, transcript-driven cleanup.